**Keeping originals intact while Claude revises its approach**

When Claude's intended changes live in a separate plan file, it can rewrite that file repeatedly while the original data stays untouched. Having a script check the plan adds further benefits. The check is objective because a machine performs it, problems surface before anything has been modified, and the script's error messages show which specific thing is wrong. Authors of Agent Skills (instructions and scripts bundled for Claude) obtain all four advantages from one workflow design, the plan-validate-execute pattern.